An `APIStatusError` caught from the Claude API Python SDK (latest version) has six attributes that describe the error response. `status_code` is the HTTP status. `type` is `error.type`, and `api_message` is `error.message`. `details` is `error.details`, and `error_code` is `error.details.error_code`; these two have a value only if the response includes one. `request_id` identifies the request.

```python
client = anthropic.Anthropic()

try:
    client.messages.create(
        model="claude-opus-5-6",
        max_tokens=1024,
        messages=[{"role": "user", "content": "Hello, Claude"}],
    )
except anthropic.APIStatusError as e:
    print(e.status_code, e.type, e.api_message)
    print(e.error_code, e.details, e.request_id)
```